**Two ways past a rejected computer use tool version**

After a Claude model refuses a computer use tool version with a 400 error, the request needs a version that the model accepts. One option is an earlier tool version, though only where one is listed for that model and platform. The other is the computer use toolset: remove `computer_20250124` or `computer_20251124`, put `computer_toolset_20260801` in its place, and complete the remaining migration changes. That path requires a model with toolset support.